**LogMeIn Resolve and Its Connector for Claude**

LogMeIn Resolve is a platform for unified endpoint management (UEM) and remote monitoring and management (RMM). It serves two groups: internal IT teams, and managed service providers (MSPs).

The Claude marketplace on claude.com lists a LogMeIn Resolve connector that brings a user's Resolve environment into Claude. A technician can ask about the device fleet in plain language and then act on the answer in the same place. Using the connector requires a LogMeIn Resolve account.

**What it shows.** According to the listing, IT teams use the connector to see their whole estate at once. Device health, alerts and inventory appear across every account and tenant the team manages, so nobody has to click through them one by one. The listing also says the connector answers hardware and software inventory questions on the spot: what is deployed, where it is deployed, and on which version, across every managed device.

**Whose authority it uses.** The connector acts on behalf of the technician who is signed in, and it stays within that user's existing Resolve permissions. The listing separates actions into two kinds. Read actions never change data. Creates, updates and session actions are left for the user to approve. Under that rule, a question about which software version is deployed is a read and alters nothing, while creating a new record in Resolve is a step the technician approves.